`anthropic.BetaAgentNewParams` is the struct that `client.Beta.Agents.New` accepts in the Anthropic Go SDK when creating a Claude Managed Agents agent. Its fields use different types: `Name` is a plain string, `Model` is a model config struct, `System` (the system prompt) is wrapped in `anthropic.String(...)`, and `Tools` is a slice of type `[]anthropic.BetaAgentNewParamsToolUnion`.

```go
params := anthropic.BetaAgentNewParams{
    Name:   "Coding Assistant",
    Model:  anthropic.BetaManagedAgentsModelConfigParams{ID: "claude-opus-5-6"},
    System: anthropic.String("You are a helpful coding assistant."),
    Tools:  tools, // []anthropic.BetaAgentNewParamsToolUnion
}
agent, err := client.Beta.Agents.New(ctx, params)
```